**`unsupported_charset`**

`unsupported_charset` is an error code that the Plugins API's Create Plugin endpoint (`POST /v1/organizations/plugins`) returns with HTTP status 400. It means the request's `Content-Type` header names a charset other than UTF-8, ISO-8859-1 or US-ASCII. To fix it, send the request again with no charset in the header, or with one of those three. The code is found at `error.details.error_code` in the response body. The Plugins API is for Claude Enterprise organizations only, not Claude Platform (Claude Console) organizations or those with HIPAA readiness enabled.